A cloud engineer named Noor has her team running Claude Code against Bedrock. After an infrastructure change, replies stop coming through, and she begins rotating AWS credentials on a hunch. The message on screen has this form:

```
Bedrock streaming response has content-type "..."; expected "application/vnd.amazon.eventstream"
```

A content type is the label on an HTTP response that states its format. Claude Code expects Bedrock streaming responses to have the content type `application/vnd.amazon.eventstream`, and a different one produces this error. The first quoted value shows the content type the response actually had.

Claude Code classes the message as a network error. Credential trouble has its own wording, such as the authentication error `AWS credentials expired or invalid`. Noor therefore sets the credentials aside, notes the unexpected content type and takes the issue to network troubleshooting.